**What to log now so a Claude API thinking error can be escalated later**

*Designing our error logging. We currently keep the status code and a shortened message. Enough for a support ticket?*

No. When you ask support about a thinking error, send two things: the `request-id` header of the response and the whole error message. Capture both at the moment of failure, and turn off the shortening.

The status alone says little, since errors such as a modified thinking block, an invalid signature, and a rejected `display` value are all 400 `invalid_request_error` responses. The full text separates them, and many messages begin with a position such as `messages.{i}.content.{j}`.